Risk detection, the feature of self-hosted Claude Managed Agents that reviews agent sessions for risks, has three prerequisites. The server must run a release that includes risk detection, and upgrading the server is the way to get one. The person turning it on needs the `admin` role. Finally, the server's inference credential must be able to call Claude Haiku 5.5 (`claude-haiku-5-5`) at the inference provider.